**How do I turn on dreaming for my agent? Is it just another flag in Claude Managed Agents?**

It takes an access request. Dreaming and MCP tunnels are two Claude Managed Agents features in a research preview, which is more limited than the Managed Agents beta around it. You can use the beta with cloud or self-hosted sandboxes without applying, but that open access doesn't extend to these two features. To enable either one, request access to the research preview through the form at https://claude.com/form/claude-managed-agents.